**Can I just type a question about our usage instead of reading dashboards?**

*I'm not much of a data person. Is there somewhere in Claude Enterprise where I can ask about spend in normal words?*

Yes, that's Analytics chat, one of the tools in Analytics in your Claude Enterprise account. You ask about your organization's analytics in plain language, and you get back a chart and a short summary.

It works on the same analytics you would otherwise read in the Analytics dashboard, which covers your organization's usage and spend. If you have the Owner or Primary Owner role, you can access all analytics.